**Does cancelling my Claude plan disconnect my bank accounts?**

*I linked my banks to Personal Finance in Claude. I assume that cancelling my subscription unlinks everything automatically?*

That assumption is wrong. Your banks stay linked to Personal Finance in Claude until you unlink them yourself, and cancelling a Pro, Max, or Ultra subscription doesn't do it for you. Timing matters too, because you can't open Personal Finance after your paid plan ends. If you don't plan to come back, unlink your banks before the plan ends. A cancellation takes effect at the end of the current billing period, so the days left in that period are the time to do the unlinking.